A payments company's security engineers use Claude for an internal alert-triage tool and are enrolled in Anthropic's Cyber Verification Program. They hesitate to add safeguards, worried that one enrollment might cancel the other. Nobody remembers what else the company's organizations have joined.

That pairing is allowed. Enterprise Frontier Safeguards (EFS), a beta feature on Claude Models on Google Cloud (Anthropic managed), can be combined with the Cyber Verification Program.

The forgotten enrollments are the real risk, because EFS can't be combined with some Anthropic access programs. The engineers should gather a list of the programs that the company's organizations use and give it to their Anthropic account team or to Anthropic support. EFS is also limited to eligible organizations, so an organization that Anthropic hasn't approved has to apply first.